**A session goes `running` although you sent no event**

In Claude Managed Agents with async tools (a beta), a session can return to `running` when you have sent no event. One explanation is a tool removal on the primary thread: you updated the agent's tools and took away the tool of a call that was waiting for your answer. The server closes such a call with an error, and the calling script carries on from that error. Closing may be delayed until the thread runs again, for example following your next `user.message`, and confirming the call during that delay won't let it run.